The custom audience mapping test checks one setting on the Keycloak client of a self-hosted Claude Managed Agents deployment, in the realm that accepts the deployment's workload authorization grants. The administrator changes the **Custom audience mapping** value and has the test agent call a tool. The session's deployment log must show an `answer` of `invalid_grant`. The administrator then restores the original value, and the same tool call, made in a new session, must work.